Highspot by Seismic is part of Seismic, according to the plugin's listing in the Claude marketplace. The same listing describes Seismic as "the Go-To-Market Performance company." The plugin itself is offered to sellers for searching content, getting answers, seeing analytics and taking action, and its page is found at claude.com/marketplace/plugins/highspot.